**New content that looks like it belongs in the house format**

Karim, an analyst, prepares investment memos in a company Word template with set headings and a carefully sized summary table. Text drafted elsewhere arrives in the wrong style, and pasted figures stretch the columns.

Filling templates with Claude for Word avoids both problems. The add-in, available on Pro, Max, Team, and Enterprise plans, drafts sections in the document's own heading and paragraph styles. Because Claude uses the template's formatting, new headings, bullets, and table entries match what is already there. Tables populate in place, without reflowing the layout or changing column widths.

With the template open, Karim can ask, "Draft the Key Risks section with four risks in the template's style," and then, "Populate the summary table with revenue, gross margin, and net retention for the last three years."